`default_inference_geo`, in the `data_residency` block of the Anthropic Terraform resource `anthropic_beta_workspace`, is the inference geo applied when requests omit the parameter. Its available values are "global" and "us", and it defaults to 'global' if omitted. The value must be a member of `allowed_inference_geos`, the list of permitted geos, unless that list is `"unrestricted"`. Removing it from the configuration keeps the current value.

```terraform
data_residency = {
  allowed_inference_geos = ["us"]
  default_inference_geo  = "us"
}
```